Manual algorithm review, as Anthropic's October 6, 2025 article "Optimize code performance quickly" describes it, is a systematic check of code for nested loops, inefficient data structures and redundant operations. The reviewer calculates time complexity and replaces brute-force solutions with optimized implementations. According to the article, the method demands deeper knowledge of the codebase, and since modern codebases can contain upwards of hundreds of thousands of lines, critical bottlenecks hide in unexpected places that escape initial review.